Before a busy season, Ingrid wants to freeze about two hundred Plugins at their current versions for her manufacturer's Claude Enterprise organization. Her script loops over them as fast as it can, while a teammate's job uploads new versions at the same time.

Both jobs draw on one allowance. The Update Plugin endpoint of the Plugins API, `POST /v1/organizations/plugins/{plugin_id}`, is limited to 60 requests per minute per organization. That limit is shared by all Plugins API requests that create, change, or delete something, so her teammate's uploads count against the same 60.

Ingrid should pace her loop so that the combined write traffic stays within 60 requests a minute. She should also be sure about the freeze, since pinning a served version cannot currently be undone.